**Which Compliance API setting answers your membership question?**

Questions about how people get into an organization, and whom they can reach afterward, map to specific entries in the Compliance API's effective settings response, `GET /v1/compliance/organizations/{organization_id}/settings`.

**If you need to know how members are provisioned,** read `sso_provisioning_mode`, whose type is `provisioning_mode`. Its value is `jit_advanced`, `jit_permissive`, `login_only`, `scim_advanced`, or `scim_permissive`. The two just-in-time (`jit_`) modes are reported only while single sign-on is enabled, and the two SCIM modes only while directory sync is enabled. In any other case the value is `login_only`, whatever configuration is stored.

**If the question is who can be invited,** read `allowed_invite_domains`, the email domains allowed for invitations. The admin setting in Claude Team and Enterprise is "Allowed email domains". Some Claude Console organizations can also invite people whose domains are not on the list.

**If the question is who can find the organization themselves,** read `discoverable_domains` instead. Users with those email domains can find the organization and join or ask to join. Admins see this as "Discoverable" in the list of domains.

**For access to Claude Tag,** use `claude_in_slack_access_mode`. With `open`, anyone in a connected workspace such as Slack can use it. With `require_linked`, access goes to members who linked their Claude account, and with `require_permission`, to members whose role allows it.

**For what members can ask of their own admins,** read `disabled_admin_request_types`. It is a list of what is blocked: the kinds of request, such as `enable_connector`, that members cannot send.

**For who can reach Anthropic's support team,** read `support_contact_designated_groups`. It contains the IDs of the groups whose members can make contact, and it corresponds to the admin setting "Message the Anthropic team".